**One step, many items: which Claude Platform surface?**

Suppose a developer must apply an identical step to a long list of items, and handling each item takes several model calls. That workload can be built on the Messages API, and it also has a second route: Claude Managed Agents (beta). Job size and call count decide whether that route is worth raising. When the list is short, or when a single call per item is enough, the job isn't one that Managed Agents is aimed at.